Log-based sizing and single-request timing both yield seconds and nothing about quality when a latency change for a Claude API workload is examined. In a measured latency search, a change assessed either way must therefore meet the eval once. It can do so inside a combination (a set of changes switched on together) or at the later stage where each kept change is removed once. Changes sized from logs carry a further restriction: they are not crossed into the combinations.